**How do I see my current settings in the Claude Code Discord plugin, and which options can I change by command?**

Run `/discord:access` with no arguments to print the current state. The output covers the DM policy, the allowlist, pending pairings and enabled channels.

To change a config key, use `/discord:access set <key> <value>`. Five keys are accepted: `ackReaction` (a reaction on receipt), `replyToMode` (threading of split replies), `textChunkLimit` (the split threshold), `chunkMode` (the split strategy) and `mentionPatterns` (regexes that count as a mention). For example:

```
/discord:access set ackReaction 🔨
```

The DM policy has a separate command, `/discord:access policy`, which takes `pairing`, `allowlist` or `disabled`.